**Setting `inference.model_fallback` to `false`**

With `inference.model_fallback` set to `false` and the change applied, a self-hosted Claude Managed Agents server uses only the models that its agents name. If a safety classifier then declines a request, no other Claude model steps in, and the turn ends with a refusal. That matches how every provider other than `anthropic` already behaves. Only `anthropic` accepts this setting, so delete it before you move the server to a different inference provider.